**Q: We see `504 Gateway time-out` on Zoom Scribe fast mode. Doesn't that mean our backend is down or the route is broken?**

Not necessarily. The Scribe troubleshooting guide in the Zoom plugin (anthropics/knowledge-work-plugins) says the request likely reached your backend, but synchronous processing took too long for the edge/proxy path. Public HTTPS can time out even when the request path is valid and the backend is healthy.

The guide's observed hosted sample timings show the scale. A ~17.2 MB MP4 took about 26s, and a ~38.6 MB MP4 took about 26-37s. A ~59.2 MB MP4 reached backend completion in about 32-34s, yet some browser requests still timed out first. These are observed samples rather than guarantees.